An analytics notebook vendor is onboarding a retailer whose pricing, supply and marketing teams will all use the product and pay for Claude usage themselves. The vendor's developer can't tell whether to set up one customer record or three.

In Linked billing, in beta on the Claude API, the record is a user profile, kept in the vendor's own Claude organization to stand for a customer. The organization that gets linked is whichever one the customer selects while approving the vendor's OAuth app, so the developer asks the retailer how its teams use Claude organizations. The answer sets the mapping:

- If the three teams share one Claude organization, a single profile covers all of them.
- If each team has its own Claude organization, the vendor uses one profile for each organization, three in this case.